The final item of the QuickDesign skill's pre-generation checklist, in the anthropics/claude-plugins-community repository, has Claude verify the prompt's style. An edit-style prompt asks the model to modify an existing reference image, such as the avatar passed as `@Image1`; a compose-style prompt asks for a new frame. The checklist wants the first form and not the second:

```
Edit @Image1: ...
```

```
Compose a frame...
```

According to the skill, a compose-style prompt triggers regeneration and loses the avatar's authenticity.